**Ignoring the migration notice on a claimed Claude account**

A person who never selects a migration option after their employer claims the company domain ends up with a fresh Claude Enterprise account, which is the default outcome. The data from their personal Claude account arrives by email, while the personal account is deactivated and stays inaccessible. All of this takes effect at the deadline of the Claude Enterprise domain claim, 30 days after the admin initiated it, when every remaining unmigrated personal account on the domain is deactivated.